A finance director is reviewing a long engineering estimate and asks whether AI assistance has ever shortened a project of that length in practice. One reported case comes from Anthropic's case study on Augment Code, a company whose development tools use Claude on Google Cloud. An enterprise customer of Augment completed a project in two weeks. That customer's CTO had first estimated the same work at 4-8 months. The director should read the figure for what it is: the result of one customer on one project, measured against the CTO's initial estimate. The case study offers it as evidence that Augment's system, which pairs large language models with knowledge of an organization's code, made development teams more efficient.